How thoroughly should a doctor examine a participant at each study visit? A clinic manager booking appointment slots for a new trial asks this because a head-to-toe check and a quick focused one need different bookings. Anthropic's clinical-trial-protocol skill, in the life-sciences repository, sets two kinds of examination in protocol Section 8.2. A complete physical examination, covering all body systems, is scheduled at the baseline visit and the final visit. A directed physical examination, focused on findings related to the study intervention, is scheduled at the interim visits between them. The listed components are general appearance, vital signs, HEENT, cardiovascular, pulmonary, abdominal, neurological, musculoskeletal and skin. The manager therefore books full examinations for the baseline and final visits, and directed ones in between.